The same Terraform code for a veterinary appointment assistant plans cleanly on one laptop and fails on a freshly set-up one, which complains about an argument. The repository ignores Terraform's lock file, and the new machine picked up a later minor release of the Anthropic Terraform provider.

A new release can demand configuration changes for two reasons. First, the provider generally follows Semantic Versioning 2.0.0 conventions, but a minor version can still include some backward-incompatible changes. Second, the provider is in beta, so resource types and their arguments can change in ways that require updates to existing code.

The fix is to commit the lock file to the repository. The team then chooses when to take a new release, and can make any needed configuration updates as part of that upgrade.